For a penetration-test report writer that serves Claude to security consultancies, a developer is wiring possible-misuse reports into a ticket queue. His draft watches a folder named after the company's organization ID and picks out IDs that begin with `rvc_`, copying a description written for Claude Platform.

That draft would miss the reports. The company runs Enterprise Frontier Safeguards (EFS, in beta; Google Cloud says Preview) on Claude Models on Google Cloud (Google managed). There, when automated review finds possible misuse, a report called a Safety Case appears at this path, which contains no organization ID:

```
gs://YOUR_BUCKET/review-cases/
```

The case's ID is a UUID, and it doesn't start with `rvc_`. The fix is to watch `review-cases/` directly and drop the prefix filter. Each ticket should carry a deadline, since Anthropic may take action if a case gets no response within 7 calendar days.